**Questions and answers: the scope of the Zoom plugin's meeting-events use case**

*Where does this use case live, and what is it for?*
"Meeting Details with Event Subscription" belongs to the partner-built Zoom plugin for Claude in the anthropics/knowledge-work-plugins repository on GitHub. It covers retrieving meeting details and subscribing to meeting events through webhooks, the messages Zoom sends to an application's endpoint.

*Which events does its reference table list?*
There are six: `meeting.started`, `meeting.ended`, `meeting.participant_joined`, `meeting.participant_left`, `meeting.sharing_started` and `meeting.sharing_ended`.

*Can an application tell when someone shares a screen?*
Yes. The start of a screen share triggers `meeting.sharing_started`, with `participant` and `sharing_details` as key payload fields. The end of the share triggers `meeting.sharing_ended`, for which `participant` is the key field.

*Which identifier should be used to track a meeting?*
The guide recommends the meeting UUID. For recurring meetings, it describes the UUID as more reliable than the meeting ID.

*What if the application needs live audio or video?*
That need is handled by a related use case, Real-Time Media Streams, which deals with accessing live audio and video during a meeting.

*And recordings?*
Recording & Transcription is the use case to consult. Its topic is downloading recordings after a meeting ends.

*Where does creating meetings from code fit?*
The guide refers readers to Meeting Automation, which covers creating and managing meetings programmatically.